**Q: Am I right that the completion callback in the Zoom plugin's Windows `AuthServiceEventListener` runs whenever authentication finishes, even if it failed?**

No, it runs only on success. In the Windows Meeting SDK reference of the partner-built Zoom plugin (Anthropic's knowledge-work-plugins repository), the template's constructor takes a function pointer `void (*onComplete)()` and stores it as `onAuthComplete`. The method `onAuthenticationReturn(AuthResult ret)` calls that pointer only when the result is `AUTHRET_SUCCESS` and the pointer is non-null. Failure results are written to `std::cerr` without invoking it.

```cpp
AuthServiceEventListener::AuthServiceEventListener(void (*onComplete)()) 
    : onAuthComplete(onComplete) {}
```

The success branch of the switch statement reads:

```cpp
case AUTHRET_SUCCESS:
    std::cout << "Authentication successful" << std::endl;
    if (onAuthComplete) onAuthComplete();
    break;
```